**Three ways to read Idira SWA token claims, compared**

Debugging Workload Identity Federation to the Claude API often means looking inside the JWT-SVID, the short-lived token that Idira Secure Workload Access (SWA) issues. The method depends on how the workload obtains it.

| Situation | Method |
| --- | --- |
| spiffe-helper writes the token to a file | Decode the file with `jq` |
| A token provider function fetches it from the SWA Agent | Fetch and decode one, for example with py-spiffe |
| Python can't run there | Make a test call, then read the claims on the Claude Console's **Authentication events** tab |

The file method prints the issuer, subject, audience and lifetime:

```bash
jq -rR 'split(".")[1] | gsub("-";"+") | gsub("_";"/") | @base64d | fromjson
 | {iss, sub, aud, lifetime: (.exp - .iat)}' "$ANTHROPIC_IDENTITY_TOKEN_FILE"
```

The provider method requires `SPIFFE_ENDPOINT_SOCKET` to be set first. In Python:

```python
import base64, json
from spiffe import JwtSource

with JwtSource() as source:
    svid = source.fetch_svid(audience={"https://api.anthropic.com"})
payload = svid.token.split(".")[1]
claims = json.loads(base64.urlsafe_b64decode(payload + "=" * (-len(payload) % 4)))
print("sub:", claims["sub"])
```

Both local methods belong where the workload runs. In Kubernetes, enter the application container with `kubectl exec`. On VMs and bare metal, run as the workload's user. A debug container or host shell that the node group's policy doesn't match receives no JWT-SVID from SWA.

Web-based decoders are absent from the table on purpose: the token is a live credential and must not be pasted into one.